Beatriz manages build pipelines for a publisher that keeps some repositories on GitHub and others on GitLab. She wants Claude running inside both sets of pipelines. The company reaches the Anthropic-operated Claude API through its Google Cloud project.

That arrangement is Google Cloud (Anthropic managed), and the answer differs by platform. Claude Code GitLab CI/CD works on every provider, so the GitLab side is covered. Claude Code GitHub Actions works with a Claude subscription, the Anthropic Console, Amazon Bedrock, Google Cloud (Google managed), and Microsoft Foundry, but not with Claude Platform on AWS or Google Cloud (Anthropic managed). For the GitHub repositories, Beatriz needs one of the five supported options, such as an Anthropic Console API key or Google Cloud (Google managed), the Google-operated offering set with `CLAUDE_CODE_USE_VERTEX`.